A script that provisions federated access to Claude Platform from CI has to send both the API version header and an OAuth bearer token carrying the `org:admin` scope on every call. With curl, the token goes in the `authorization: Bearer` header. The URLs it calls begin with `https://api.anthropic.com/v1/organizations/`, the home of the Admin API's Workload Identity Federation endpoints for federation rules, federation issuers and service accounts.